A `404` from `GET /v1/organizations/connectors/{connector_id}` on the Claude API can mean that the beta header is missing. Without the header, the Get Connector endpoint responds just as a nonexistent route would. The header that has to accompany each call is `anthropic-beta` with the value `ce-connectors-2026-09-16`. Get Connector is in beta as part of the Connectors API, available only to Claude Enterprise organizations; HIPAA-readiness-enabled organizations and Claude Platform (Claude Console) organizations are excluded.

```bash
curl https://api.anthropic.com/v1/organizations/connectors/$CONNECTOR_ID \
    -H 'anthropic-version: 2026-10-21' \
    -H 'anthropic-beta: ce-connectors-2026-09-16' \
    -H "Authorization: Bearer $ANTHROPIC_API_KEY"
```